Stable endpoints of the Claude API come with a deprecation period before they change, but code that works with dreams cannot count on one. The shapes of requests and responses for these asynchronous memory-reorganizing jobs are volatile, so a field read today from a `BetaDream` object might look different later without that period. The reason is the release stage of the Dreams API, which Anthropic labels a research preview.